`credential_host_restricted` appears every time an engineer at a sports-statistics site tries to store a password so that Claude can query a league's feed. Nothing in the Claude Tag Bundle she is editing mentions the feed's host.

The cause can sit in a different Bundle. In the Claude Tag API (beta, Claude Enterprise organizations only, beta header `experimental-claude-tag-2026-10-21`), a block domain entry refuses Claude's requests to the hosts it names. If any of the organization's Bundles blocks a host on port 443, adding a credential for that host returns this error. Block entries match every port by default, so a default block entry is enough. She should list each Bundle's domain entries to find it.

Credentials that already exist for the host follow the order of precedence: a channel's Bundles come ahead of its workspace's, and at the same level a block entry wins.